**The key's ready in Google Cloud KMS and I'm handing off to our Claude admin. Is the key's short name all they need?**

They need the full resource name. Whoever adds the key in Claude for customer-managed encryption keys (CMEK) uses a value in this format:

```text
projects/<your-project-id>/locations/<region>/keyRings/<your-keyring-name>/cryptoKeys/<your-key-name>
```

In the Google Cloud console, go to the key ring details page, open the key's **Actions** menu, and click **Copy resource name**. The gcloud CLI prints the same value:

```bash
gcloud kms keys describe <your-key-name> \
  --project=<your-project-id> \
  --location=<region> \
  --keyring=<your-keyring-name> \
  --format="value(name)"
```

On Claude Platform, the admin pastes it into the **Key resource name** field when adding the key in the Claude Console.